Higher accuracy together with, in many cases, fewer output tokens is an attractive pairing for any application that reads images full of fine detail. Dense technical images, web application interfaces, and detailed screenshots are the inputs where this pairing appears. It describes the vision improvement of Claude Fable 5, which is substantially more accurate on such material than Claude Opus 4.8.